Wei maintains a cleanup script that removes old plugins from build machines. It currently searches the printed output for error wording, and he wants a sturdier way to notice when a removal stopped because settings may still turn the plugin on.

Claude Code gives two signals. In that situation `claude plugin uninstall` exits with code 1, and when the command runs with `--json`, the result carries:

```text
failureCode: "settings_still_on"
```

Wei's script can check the exit code and that field. The plugin stays installed with its saved data intact, and `/plugin` shows the same message interactively. To finish the removal, he follows the last sentence of the message: repair or replace the settings file it names, or delete the plugin's entry from `enabledPlugins` in that file by hand. After that, he runs `claude plugin uninstall` again.